**Claude Platform on AWS and Amazon Bedrock are both AWS, so model coverage for customer-facing Enterprise Frontier Safeguards should match, shouldn't it?**

The two have different coverage. Enterprise Frontier Safeguards (EFS) for customer traffic, which stores the safety data of your eligible customers in a bucket that you or they hold, is in beta on the Messages API on both platforms. Claude Platform on AWS is listed with "All models". Amazon Bedrock (bedrock-runtime) names only three: Claude Fable 5.2, Claude Fable 5.1 and Claude Fable 5. If you serve Claude to customers from AWS, find out which of the two platforms you're on before picking a model, since Claude Platform on AWS has the broader listing.